**Missing IAM permission on a Claude Tag federated connection**

A missing IAM permission makes an AWS or Google API answer Claude with 403 even though the token exchange in Claude Tag's federated agent access worked. Grant the permission to the identity that the connection uses: the AWS role, the Google Cloud service account, or the federated identity when the connection names no service account. After that, ask Claude to try the request again. On AWS, the added permission takes effect without a new sign-in.